**Q: I've shipped a few SDK integrations, and in my experience the cause is often a mismatched version or a wrong parameter. Does that hold for the Zoom Meeting SDK on Android, and what should I gather before debugging?**

The Zoom plugin for Claude, in Anthropic's `knowledge-work-plugins` repository, agrees with you. Its Android Meeting SDK reference (`skills/meeting-sdk/references/android.md`) says that many issues are version or parameter mismatches. For that reason it advises collecting two things when troubleshooting: the logs and the specific error code. The wording is "Collect logs and the specific error code (many issues are version or parameter mismatches)." Note that it says many issues, not all, so a mismatch is a likely cause rather than a certain one.